**Q: I'm new to AWS administration. What access do I need to prepare AWS for Claude Desktop on 3P with Amazon Bedrock, and how often do I repeat the setup?**

A: You perform the AWS setup once, whichever authentication approach you chose. To do it, you need an AWS role that meets three conditions:

- It can use Amazon Bedrock.
- It can manage IAM Identity Center.
- It has the AWS Marketplace permissions listed in AWS's model access documentation.

The setup begins with enabling Claude models in Amazon Bedrock. Creating an IAM Identity Center permission set follows for the named-profile and in-app AWS sign-in approaches, while the bearer-token and identity provider sign-in approaches skip that step. In a commercial AWS account, your end users don't need the AWS Marketplace permissions.